**Pairing session: preparing a build runner to replace a Claude Console IP allowlist**

Two engineers go over the environment for a job that will call the Claude Admin API's IP allowlist endpoints.

**Priya:** The runner exports `ANTHROPIC_API_KEY` and `ANTHROPIC_AUTH_TOKEN`. Which one will the SDK send?

**Marek:** The key. The SDK and the `ant` CLI both choose it when the two are set. We're a Console organization and this job replaces the list, which takes an access token, so unset `ANTHROPIC_API_KEY` for that step.

**Priya:** Is the key useless here, then?

**Marek:** It may be enough for reading. A Console Admin API key can read the list. So can a personal or service account key, provided it has no workspace scope and its linked account has the admin role. An access token with the `org:admin` scope reads it too.

**Priya:** Do I set headers myself?

**Marek:** The feature is in beta. Every request needs `anthropic-version` and `anthropic-beta: admin-ip-allowlist-2026-10-22`, and the SDK and CLI supply the beta one.

**Priya:** Our allowlist is on. Does that apply to these calls?

**Marek:** Yes, they have to come from an address on the list. Check how the runner connects, too. IPv4 and IPv6 each need their own range, so listing its IPv4 range doesn't cover a call over IPv6.

**Priya:** Will the API stop the job from cutting something off?

**Marek:** It protects only the job itself. It checks that the new list still includes the address the request came from, and it doesn't check whether other systems stay covered. While the allowlist is off, it skips even that check.